An engineering lead at a freight company asks four developers to learn how to build on Claude. He wants them to check their understanding along the way and to have something to show at the end, and he has started drafting his own test questions in a spreadsheet.

The Claude Academy course "Building with the Claude API" already includes 8 quizzes. Seven of them close a module: accessing Claude with the API, prompt evaluation, prompt engineering techniques, tool use with Claude, features of Claude, Model Context Protocol, and agents and workflows. The eighth is the Final Assessment, and the course ends with a completion badge.

Two modules, "RAG and Agentic Search" and "Anthropic apps - Claude Code and computer use", list no quiz of their own. Quiz 4, on tool use with Claude, is listed at 5 minutes.